Choosing a language model for a summarizing feature, a lead engineer is torn between picking on efficiency and picking on how well the output reads. She looks for a team that faced the same decision. Circleback, which turns meetings into structured insights, tested multiple AI models and open-source alternatives before it chose Claude. Anthropic's case study reports that the key differentiator was quality over efficiency. Co-founder Kevin Jacyna put it in terms of prose: "Claude's writing feels more human and is nicer to read." That judgment is Jacyna's own. The models Circleback had integrated at the time of the case study were Claude Haiku 3.5 and Claude Sonnet 4.